Priya maintains a small web framework and is tired of reminding contributors in chat who has to sign off on a pull request. She wants the requirement written down in the repository. Claude Approvals reads it from a policy file, `.claude/approvals.yml`, which says who has to approve a pull request and when Claude may approve it.

Only two top-level keys are required. `version` is the schema version, written as the bare number `1`. `rules` is a list of rules, and Priya can write them in any order.

```yaml
version: 1
rules:
  - purpose: "Every change takes one person."
    paths: ["**"]
    verdict: { claude: comments, seats: 1 }
```

Four top-level keys are optional: `mode`, `nested`, `run`, and `locals`, a map of names to values to reuse. Keys go in lower case, and Approvals refuses a file that has an unknown key. The rules apply once the file is merged into the default branch.